DirectBooker, a hotel plugin for Claude, has the traveler complete the booking directly with the hotel, on the hotel's official website. DirectBooker says this arrangement gets the traveler the direct rate. It also says the traveler keeps what they have earned, which it lists as points, elite status and benefits, and exclusive member offers.